**Derived tokens are not covered by the vault placeholder**

A vault in Claude Managed Agents (beta) hides the secret stored in it, but not a token obtained with that secret. When sandbox code uses a stored secret to fetch a third-party token, the token arrives unredacted. Fetch such tokens yourself and store them in the vault. Some agents need no vault credential for an API at all: if your application holds the key and runs the call, as with an order lookup for a support agent, no credential has to be vaulted for it.